Sorting referral documents with Cowork, a medical records clerk is tired of confirming step after step and asks her administrator whether Claude can stop asking so often.

Cowork has two modes for acting with fewer approvals, and only one is open to her. Her Claude Enterprise organization has the HIPAA configuration applied, which brings Cowork in Claude Desktop and local Claude Code under its Business Associate Agreement (BAA) with Anthropic.

"Automatically approve" mode is covered under the BAA, so it can be used with protected health information (PHI), but it is off until an Owner turns it on in Organization settings > Capabilities. "Skip all approvals" mode is not available, and no setting turns it on. Coverage means only that the BAA applies; allowing "Automatically approve" is the organization's decision.